If the font declared in a business's stylesheet does not resolve on Google Fonts, Claude is instructed to leave the house default font in place without comment. It should not try to fight the CSP, the content security policy, and it should never present a broken font as though it were working. Resolving on Google Fonts is the condition for using the owner's font at all in the smb-onboard skill, part of Anthropic's Small Business plugin.